Guidance on embedding a full-page Zoom meeting in a web application, using the Client View of the Zoom Meeting SDK for Web, is tied in the Zoom plugin to five triggers: "meeting sdk client view", "zoommtg", "full page zoom ui", "password" and "preparewebsdk". The skill that declares them carries the setting `user-invocable: false`. It is named `zoom-meeting-sdk-web-client-view`, and it ships in the partner-built Zoom plugin inside the anthropics/knowledge-work-plugins repository on GitHub.